**I tried to create a workspace with a particular human review setting and got `human_review_not_available`. Did anything get half-applied that I need to clean up?**

Nothing was applied. The Claude API's beta Create Workspace endpoint (`POST /v1/organizations/workspaces`) returns `human_review_not_available` with HTTP 400 when human review can't be set the way you asked on that Workspace, and in that case the request changes nothing. Human review is the `human_review` setting inside `inference_data_privacy`, which determines whether Anthropic's human review applies and which requires `efs-2026-10-01` in the `anthropic-beta` header.

For the next step, read the error's `message`, which tells you what to do instead. The code itself appears in `error.details.error_code`.